**Correcting a baseline profile before pricing a new tier**

Pricing a Claude tier's low-effort cell with tokens recorded at the baseline's own effort makes the tier look costlier than it is, by about the ratio between the two effort levels. That error leans toward dropping the tier from the search, a mistake that produces no visible signal. Two remedies exist: use the low-effort runs the round-0 diagnostic already bought on the old model, or scale the baseline profile down by the measured round-0 effort ratio. Either one satisfies effort matching at the cost-plausibility screen.